**Reading a notification's text in a Python Agent SDK hook**

To print or forward notifications from an agent built with the Claude Agent SDK for Python, write a hook callback for the `Notification` event. The notification's content is always available under `message` and its kind under `notification_type`, so both can be indexed directly. A title may or may not be supplied, which makes `.get("title")` the safer access. The dictionary with these keys is typed as `NotificationHookInput`.

```python
async def on_notification(input_data, tool_use_id, context):
    title = input_data.get("title", "")
    print(input_data["notification_type"], title, input_data["message"])
    return {}
```